**Decision guide: MCP server, MCP client or MCP App?**

A developer who starts with the Model Context Protocol (MCP), the open-source standard that links AI applications with external systems, can build three different things. The goal of the project decides which one fits.

| Goal | What to build |
|---|---|
| Expose your data and tools | An MCP server |
| Develop an application that connects to MCP servers | An MCP client |
| Offer an interactive app that runs inside AI clients | An MCP App |

**Choose a server when you own the data or the tools.** An MCP server is how you expose them so that AI applications can use them.

**Choose a client when you are writing the application on the other end.** Building a client means developing an application that connects to MCP servers.

**Choose an MCP App when the result should be interactive and run within the AI client.** MCP Apps are interactive apps, and AI clients are the place where they run.

Two considerations favor MCP in the first place. For developers, it reduces development time and complexity, both when building an AI application or agent and when integrating with one. It is also an open protocol with support across a wide range of clients and servers. AI assistants like Claude and ChatGPT support it, and so do development tools like Visual Studio Code, Cursor and MCPJam, along with many others. That breadth makes it easy to build once and integrate everywhere.